**Input normalization in the Cookbook's mock `weather` tool**

The mock `weather` function in the Claude Cookbook notebook on extended thinking with tool use cleans its input before looking anything up. Its data is keyed by bare city name, while Claude Sonnet 5.5 may pass "Paris, FR". The Python function, shortened here to one city, keeps only the part before the first comma:

```python
def weather(location):
    location = location.split(",")[0].strip()
    weather_data = {"Paris": {"temperature": 65, "condition": "Rainy"}}
    return weather_data.get(location, {"error": f"No weather data available for {location}"})
```

Other tool implementations that Claude calls may need a similar step.